**Members who match no group configuration**

Once an Enterprise organization moves Claude Code to per-group server-managed settings, members outside every configured group can end up with no server-managed settings at all in their local sessions. Only endpoint-managed settings, those deployed directly to the device, would remain in force, if any exist. To cover these members, for instance with a pasted copy of the organization-wide JSON so nothing changes for them, define the catch-all by clicking **Set** on **Everyone else**. Group configurations aren't yet available to organizations with HIPAA enabled.